**Second `system` block with `cache_control` (Anthropic Python SDK)**

A second `system` text block marked with `cache_control` is where a long document goes when Claude will answer questions about it. A short instruction block comes first, and the question stays in `messages`.

```python
import anthropic

client = anthropic.Anthropic()

response = client.messages.create(
    model="claude-opus-5-6",
    max_tokens=1024,
    system=[
        {
            "type": "text",
            "text": "You are an AI assistant tasked with analyzing legal documents.",
        },
        {
            "type": "text",
            "text": "Here is the full text of a complex legal agreement: [full text]",
            "cache_control": {"type": "ephemeral"},
        },
    ],
    messages=[
        {"role": "user", "content": "What are the key terms and conditions in this agreement?"}
    ],
)
```

The agreement is cached as part of the prompt prefix, and the user's question is not cached.